**Limiting Entra tokens for Claude for M365 on Amazon Bedrock**

Issuing tokens only to chosen users takes preparation in the Microsoft Entra admin center. Find the enterprise application by the ID in the Bedrock role's trust policy; Anthropic's application, `c2995f31-11e7-4882-b7a7-ef9def0a0266`, appears only after consent. Check Permissions for admin consent covering what users need, Outlook's Microsoft Graph consent included, because self-consent ends with this change. Add all add-in users under Users and groups, noting that group assignment needs Entra ID P1 or P2 and skips members of nested groups. The final step is under Properties, where "Assignment required?" is switched to Yes and saved.